`toolResult()` lets you exercise a browser toolset driver without calling the API. In the Anthropic TypeScript SDK's beta browser toolset (`browser_toolset_20260801`), you pass it a `BetaToolUseBlock` that you build by hand. The method runs your policies and your `confirm` approval callback as well as the member, so those are tested too. Below, `browser` is an instance of your `BetaAbstractBrowserToolset20260801` subclass.

```ts
await browser.toolResult({ type: 'tool_use', id: 'toolu_1', toolset_name: 'browser', name: 'navigate', input: { url: 'example.com' } });
```